Claude in Slack, the version of Claude that Anthropic introduced for Slack workspaces on October 1, 2025, carries the capabilities a user already has in Claude. These include web search, document analysis and the user's existing connections to other tools. Because those connections come along, Claude can pull context from the user's docs, emails and any other connected tools while the user stays in Slack.